**Tuning plan: trimming a relay that forwards Claude's stream events**

Our relay accepts prompts, calls `claude-opus-5-6` through the Anthropic Python SDK and forwards each event downstream without ever assembling a reply. It handles many prompts at once, and we want to try three changes in order.

1. **Go async.** `AsyncAnthropic` replaces `Anthropic`. The arguments to `messages.create` stay the same; the call gains `await`, lives in `async def main() -> None:` and is launched with `asyncio.run(main())`.
2. **Change the HTTP backend.** The async client uses `httpx2` unless told otherwise. After `pip install "anthropic[aiohttp]"`, handing it `DefaultAioHttpClient()` moves it to `aiohttp`, the option offered for better concurrency.
3. **Drop the streaming helper.** We currently use `client.messages.stream(...)`, which accumulates output, adds SDK-specific events and builds a final message. The relay needs none of that. `client.messages.create(..., stream=True)` hands back only an iterable of events and takes less memory.

All three together:

```python
import asyncio
from anthropic import AsyncAnthropic, DefaultAioHttpClient

async def main() -> None:
    async with AsyncAnthropic(http_client=DefaultAioHttpClient()) as client:
        stream = await client.messages.create(
            max_tokens=1024,
            messages=[{"role": "user", "content": "List three river names."}],
            model="claude-opus-5-6",
            stream=True,
        )
        async for event in stream:
            print(event.type)

asyncio.run(main())
```

The events travel as Server-Sent Events (SSE). Our synchronous test harness can exercise the same interface by removing `await` and writing `for event in stream:` on an `Anthropic` client.

*Known cost.* Step 3 means the SDK builds no final message object for us. If the product team later asks to store complete replies, we should reconsider `client.messages.stream(...)` for that path.